Months ago, an engineer at a video-captioning service downloaded Anthropic's file of companies that qualify for zero data retention (ZDR), and the signup flow has matched new clients against that copy ever since. The copy may be stale.

That file is the ZDR eligibility list. Anthropic can add companies to it and remove them, and every change produces a new version with its own `elst_` ID. To learn whether a newer one exists, the service repeats the first request of the API list download and compares the version ID it gets with the ID it holds.

A different ID means it should download the new file. The new file is for end customers the service hasn't marked yet, where a mark is the eligibility attestation stored on a customer's Claude API user profile. Marks made earlier aren't changed by the new version.